Automatic workflow orchestration in Claude Code, where Claude plans multi-subagent dynamic workflows for substantive tasks without being asked, can be enabled with two keystrokes from the effort control. The first key, `Tab`, changes the state of the toggle, and the second, `Enter`, makes it take effect. If ultracode isn't available, no such toggle is shown. The control is the slider opened by `/effort`, and the toggle is labeled **Ultracode**.